"Your own CA" and "your own server certificate" are the two ways to use your own certificates with a Claude Enterprise MCP tunnel. In both, you create the certificate authority (CA) and an Owner adds it in claude.ai. From there they diverge:

| | Your own CA | Your own server certificate |
| --- | --- | --- |
| CA key location | The deployment | Your own certificate system |
| Issues and renews the proxy's server certificate | The tunnel stack's setup component | You |